**Questions and answers about the Scite plugin for Claude**

*Where is Scite listed, and how is it described?*
Scite appears in the Claude marketplace at claude.com/marketplace/plugins/scite, under the tagline "Evidence-based answers grounded in research." An "Add to Claude" button on the page lets a user add it.

*What kind of answers does it claim to give?*
Scite says its answers are grounded in peer-reviewed research, and that users can verify them.

*What do its citations show?*
By Scite's account, each response draws on real scientific sources. The citations attached to a response indicate how the cited studies have been supported, disputed, or contextualized by other researchers, so a reader sees more than the existence of a paper.

*How does Scite decide which research to favor?*
The listing credits a proprietary ranking model built on citations. Scite says this model operates behind the scenes and gives priority to research that is trustworthy and validated, with the goal of helping users get from claims to evidence.

*Which tools does the listing name?*
One: `search_literature`. It is the only entry under the Tools heading on Scite's marketplace page.

*Whose claims are these?*
The descriptions of verifiable answers, citation context and ranking come from Scite's own listing text in the Claude marketplace.